Claude 3 Haiku, Claude 3 Opus and Claude 3.5 Sonnet were the models a developer could use for asynchronous batch processing on the Anthropic API as of October 8, 2024. On that date the capability was released as a public beta, not yet as a generally available product. Anthropic named it the Message Batches API, often shortened to the Batches API.